Why did a knitting pattern converter's test session cost several times its limit? The developer had set a low session budget and expected spending to stop at that exact figure, and now suspects a billing bug.

The behavior is expected for dynamic workflows (in beta) on self-hosted Claude Managed Agents, where a script written by an agent starts many agents in a background workflow run. When the session reaches its budget, each running agent finishes its current model request. With many agents working, those final requests can take a run to several times a small budget.

Letting fewer agents work at once shrinks the overrun. Lower `workflows.max_live_threads_per_run` (for each new run) and `workflows.max_live_threads` (for all of a session's runs) in the settings file, then apply the change.